# Moving memory in and out of Claude on the legacy experience

Memory can travel in both directions between Claude and other AI providers. An import brings memories from another service into Claude, and an export takes Claude's memory out for backup or migration. The legacy memory experience, which a small number of users still have, supports both. Its users see Memory in Settings > Capabilities, or a Generate memory from chat history setting in the updated Settings layout.

The inbound direction comes with limits. Imports are offered on the web and Claude Desktop, and Enterprise plans on legacy memory can't currently use them. The feature is also experimental and under active development, so an import may not always succeed in adding the pasted memories to what Claude remembers. A user can check the outcome with the "See what Claude learned about you" button, which starts a conversation with the prompt "I updated my memory. What did you learn about me?"

The outbound direction can be handled in a chat, as an alternative to viewing memory in Settings. The user sends one request: "Write out your memories of me verbatim, exactly as they appear in your memory."

Copying that exported text and pasting it into a local file on the computer preserves it. A person staying with Claude can treat the file as a backup, and a person trying a different AI service can carry the text over to it.